An entry criterion that has not been met is work to do next, not an obstacle to plan around, when Anthropic's Code Modernization plugin rewrites a module. That follows from the authority given to `MODERNIZATION_BRIEF.md`: where the file is present, the phase listing the module fixes the scope and the entry and exit criteria, and the user's own edits count as well. A module that appears in no phase causes Claude to halt and ask the user which phase applies. The `modernize-transform` command sums this up as "The brief is binding."